A help-desk worker sees the same software problems every week and wishes she could fix one herself, though she has never written production code. Anthropic's case study on Mid-Ohio Food Collective, the Ohio food bank that makes FreshTrak, gives two examples of people in other roles contributing to software with Claude. A technical support team member got her first pull request, a proposed code change, into production in under 12 hours, working through Slack. She had been set up on Claude Tag and talked through her first task by phone. Separately, a business analyst's visit to a food bank became a working prototype over one weekend, beginning with a Claude voice mode conversation on his drive home. At the Food Collective, nothing merges without a human engineer's approval.